Learners at an online cooking school keep joining live classes with a blocked camera or a weak connection, and the first ten minutes go to troubleshooting. The school's web developer wants a check that runs before anyone enters the call.

The Probe SDK Preflight Readiness Gate addresses this. It is a use case in the `zoom-general` skill of the partner-built Zoom plugin, published in Anthropic's knowledge-work-plugins repository. It adds browser, device and network diagnostics, along with a readiness policy, before Meeting SDK or Video SDK joins.

The skills needed are `probe-sdk` plus either `zoom-meeting-sdk` or `zoom-video-sdk`. The second skill depends on what learners join. If the classes are Zoom meetings embedded in the app, she picks `zoom-meeting-sdk`; if they are a custom video session app, she picks `zoom-video-sdk`. The linked guide is `use-cases/probe-sdk-preflight-readiness-gate.md`.